An agent in Claude Managed Agents can continue its work and read incoming messages while tool calls are still running, provided the session opts in. The opt-in happens only at session creation, and a request that leaves it out gets the behavior turned off. New sessions should set it, keeping in mind that the way the client answers tool calls changes as a result. The parameter is `async_tools`, written this way in a TypeScript call to the beta method `client.beta.sessions.create()`:

```ts
async_tools: { type: "enabled" },
```